The Salesflare connector for Claude offers seven listing tools and one feed tool for retrieving data from the Salesflare CRM (customer relationship management system). The listing tools cover accounts, contacts, opportunities, pipelines, tags, tasks and users, while the feed tool is named for an account's feed:

```
list_accounts
list_contacts
list_opportunities
list_pipelines
list_tags
list_tasks
list_users
get_account_feed
```

Reading follows the permissions of the connected Salesflare user.